Getting an AI-assisted draft to sound like its author takes an assistant that accepts instructions about how to write and act. A person working on professional emails, complex reports or social media posts can revise structure and clarity over several rounds with Anthropic's Claude until the result carries their voice. That back-and-forth works because Claude follows direction on personality, tone and behavior, the qualities described as being steerable and collaborative.